When a workflow is specific to one organization and no tool in Claude Desktop's public directory provides it, a Team or Enterprise organization can build its own local MCP server package and add it. Owners and Primary Owners do this in Claude Desktop by following Settings > Extensions > "Advanced settings" > Extension Developer > "Install Extension…" and choosing the .mcpb package file. The feature is called custom desktop extension upload.